Testers of Amara's online lecture app found a confusing moment. The lecturer turned messaging off midway through class, yet students still saw an active text box and no explanation.

The Zoom Video SDK for Web announces such changes with the `chat-privilege-change` event, whose payload contains `chatPrivilege`, the chat permission level. The chat example in the Zoom plugin for Claude reacts to it as follows:

```javascript
client.on('chat-privilege-change', (payload) => {
  const { chatPrivilege } = payload;
  
  if (chatPrivilege === ChatPrivilege.NoOne) {
    disableChatInput();
    showNotification('Chat has been disabled by host');
  } else {
    enableChatInput();
  }
});
```

When the value is `ChatPrivilege.NoOne`, which means chat cannot be sent, the example disables the input and displays "Chat has been disabled by host". For any other value it enables the input. With this listener, Amara's text box follows the lecturer's setting.